A project manager is building the launch timeline for a Phase 2 trial and needs to know which sign-offs have to be in hand before the first day.

For one of them, she turns to the NIH/FDA clinical protocol template that comes with the clinical-trial-protocol skill in Anthropic's anthropics/healthcare GitHub repository. Under Section 10.1.1, Informed Consent Process, it says that before the trial begins, the investigator should have written approval from the Institutional Review Board (IRB). That approval covers three things: the protocol, the written informed consent form or forms, and any other written information to be provided to participants. She therefore schedules IRB written approval ahead of the start date and adds any written handouts meant for participants to the list of items needing it, alongside the protocol and consent forms.